Shift rosters for a hotel's housekeeping team involve many constraints, and a scheduling tool on Claude Opus 4.8 hands them to the model with only a prompt. The responses never contain any reasoning, even for the hardest weeks.

Claude Opus 4.8 and Claude Opus 4.7 have thinking off unless the Messages API request asks for it. The value to send is `"adaptive"`, which lets Claude determine whether and how much to think:

```json
{
  "thinking": {"type": "adaptive", "display": "summarized"}
}
```

The `display` value is there because both models default to `"omitted"`, which leaves thinking blocks empty; `"summarized"` fills them with summary text. Extended thinking, type `"enabled"` with a token budget, returns a 400 error on Opus 4.8 and Opus 4.7. Both models also accept `"disabled"`, which keeps thinking off.